**Reading past the first page of RBAC Roles**

When a Claude Enterprise organization has more RBAC Roles than fit in one response from `GET /v1/organizations/rbac_roles`, the Claude API signals it with a true boolean and hands back an opaque token:

```json
{
  "has_more": true,
  "next_page": "eyJjdXJzb3IiOiAicmJhY19yb2xlXzAxIn0"
}
```

To continue, the client copies that token into its next List RBAC Roles request. The boolean is `has_more`, the token is `next_page` (typed as string or null), and the optional query parameter that receives the token is `page`. Only Claude Enterprise organizations can call this API.